**`createMeetingWithRetry` in the Zoom plugin**

`createMeetingWithRetry(accessToken, meetingData, maxRetries = 3)` is the function that the Zoom plugin's meeting lifecycle example (in Anthropic's knowledge-work-plugins GitHub repository) uses to handle Zoom's per-user limit of 100 create/update operations per day. It wraps `createMeeting`, the example's helper for creating meetings. If the error message includes `Too many requests` and attempts remain, it waits 5 seconds and tries again. The error is rethrown when the last attempt fails, and any other error is rethrown immediately.

```javascript
async function createMeetingWithRetry(accessToken, meetingData, maxRetries = 3) {
  for (let attempt = 1; attempt <= maxRetries; attempt++) {
    try {
      return await createMeeting(accessToken, meetingData);
    } catch (error) {
      if (error.message.includes('Too many requests')) {
        console.log(`Hit per-user limit. Attempt ${attempt}/${maxRetries}`);
        if (attempt < maxRetries) {
          await sleep(5000);  // Wait 5 seconds
          continue;
        }
      }
      throw error;
    }
  }
}
```